**Worked example: one chart-reading feature, four platforms**

A team has a feature that sends a chart image to Claude and asks for a summary. On the Claude API it references each chart by URL in an `image` content block. The team wants to know what changes on four other platforms. Vision, meaning image input, is part of every Claude model, so model choice plays no role in the answer.

**Microsoft Foundry.** Image input works through the Messages API for all Claude models, which is the interface the feature already calls.

**Amazon Bedrock.** The Messages API handles images for all models here, yet base64 is the sole permitted source. URL references are out, and so are Files API `file_id` references. The application must fetch each chart and embed its base64-encoded bytes in the request. Should the team later rebuild the feature on Claude Managed Agents in Amazon Bedrock, images remain supported for all models, again as base64 only.

**Claude Models on Google Cloud (Google managed).** The same rewrite to base64 is required for this Messages API. In addition, requests have to respect a size limit below the Claude API's.

**Claude Models on Google Cloud (Anthropic managed).** Unlike its Google-managed counterpart, this offering does not confine images to base64, so the charts need no conversion. It supports vision in the Messages API and in Managed Agents.

The result is a single new code path, fetching and encoding, shared by Amazon Bedrock and the Google-managed offering.